# The Claude Compliance API: what it is and who can use it

The Compliance API is Anthropic's programmatic route to an organization's records of Claude use. Software written or chosen by the organization calls the API and pulls three kinds of material: activity feed events, chat data, and file content. Its scope is the organization's whole set of Claude deployments.

The purpose of the API is oversight with the organization's own tools. A team uses it to monitor Claude usage, to audit that usage, and to meet its compliance requirements. The API supplies the data, and the organization does the monitoring and auditing in software it controls.

Audit log events are part of what the Compliance API includes. With those events available through the same API, an organization gets a full view across all of its Claude deployments.

Access depends on what kind of customer the organization is. The Compliance API is available to two groups:

- organizations on the Enterprise plan
- Claude Platform customers in Claude chats

One exception matters when choosing where to start. Organizations that run on Anthropic's dedicated government deployments, of which Claude for Government is an example, use a separate Compliance API.

Endpoints, setup instructions, and reference material for the API are published in the Compliance API documentation on Claude Platform Docs, which also covers enabling the API and creating the access keys needed to start pulling data.